**Approving a tool call that came from a subagent**

Dev is wiring an approval screen for a multi-agent research tool built on Claude Managed Agents (beta in the Claude API). Some permission requests on the main stream clearly come from helper agents, and he has started storing their thread IDs so he can address his replies to the right one.

He can drop that bookkeeping. When an `agent.tool_use` event (a call to a built-in agent tool) has `session_thread_id` set, it was cross-posted from a subagent's thread so that its permission request shows up on the primary thread's stream. On a thread's own events the field is empty.

The value is informational only, which makes it useful for a label on his screen. The server routes the matching `user.tool_confirmation` or `user.tool_result` by `tool_use_id`, so his client does not send `session_thread_id` back.